**Is passing just my results array to `pushMessages()` enough? Using the Claude PHP SDK.**

No, pass two messages: Claude's assistant turn first, then a user message holding your results. The beta tool runner in the PHP SDK skips its own automatic append on any turn where you call `pushMessages()`, so you supply both parts. Guard the call as well:

```php
if ($toolResults !== []) {
    $runner->pushMessages(
        ['role' => 'assistant', 'content' => $message->content],
        ['role' => 'user', 'content' => $toolResults],
    );
}
```

This sits inside `foreach ($runner as $message)`, and `$toolResults` is the array of `tool_result` blocks that you built for the turn's tool calls. The condition matters for ending the run. On a turn where Claude calls no tool, push nothing and leave the state untouched so that the loop exits.